**Q: My understanding is that Morgan Stanley spent more than a year building its AI agent for mismatched financial records. Is that accurate?**

No, it was faster than that. According to Anthropic's December 18, 2026 article, Morgan Stanley worked with Anthropic to develop the agent in under five months, using Claude Sonnet 4.6. The agent helps the firm's controllers investigate breaks, the finance term for differences between records. Controllers are the finance staff who trace information across multiple systems at each monthly close to find out why records don't match. By the article's date the agent was in production.